When the law changes, a legal team with 10,000 signed agreements needs to know which of them to re-evaluate. Spellbook's library and repository features address this by indexing a firm's contracts together with its recurring questions about them. A related problem arises when a single term changes and the edit has to carry correctly through every document in a deal. For such complex, multi-document edits, the legal AI company offers Spellbook Associate.